Noor administers Claude Code on the web for an organization that uses both environments hosted by Anthropic and self-hosted ones. Picking a default meant remembering which was which. She also needed session IDs for troubleshooting, and after revoking a token she wanted confirmation that it had worked.

Claude Code 2.1.334 (December 1, 2026) improved admin settings in all three places. The Default environment list was grouped under Anthropic-hosted and Self-hosted headings. In a self-hosted environment's admin details, any session's row opened to show its ID and any runner. Revoking a self-hosted session's or runner's token showed a message saying that the token was revoked.

When an engineer reports a problem, Noor opens the environment's admin details and expands the session's row to get its ID and runner. If she revokes the token, the message confirms it.